**Questions and answers: beta identifiers for Skills in the Anthropic Python SDK**

Skills are packages of instructions and code that Claude loads for specific tasks. The answers follow the Claude Cookbook Skills tutorial of October 14, 2025, which uses the beta Claude API.

**Which beta values does a file-creating Skills request use?**
There are three. Code execution is enabled by `code-execution-2025-08-25`. Downloading files requires `files-api-2025-04-14`. The Skills feature itself is enabled by `skills-2025-10-02`.

**Where do they go in a message request?**
They go in the `betas` parameter, which is used in place of `extra_headers`. A complete call that asks `claude-sonnet-4-6` to use the Excel skill looks like this:

```python
response = client.beta.messages.create(
    model="claude-sonnet-4-6",
    max_tokens=4096,
    container={"skills": [{"type": "anthropic", "skill_id": "xlsx", "version": "latest"}]},
    tools=[{"type": "code_execution_20250825", "name": "code_execution"}],
    messages=[{"role": "user", "content": "Create an Excel file..."}],
    betas=["code-execution-2025-08-25", "files-api-2025-04-14", "skills-2025-10-02"],
)
```

**How is the beta enabled when listing skills?**
The Skills API needs the skills beta header. The tutorial sets that header once, when constructing a client, through `default_headers`:

```python
client_with_skills_beta = Anthropic(
    api_key=API_KEY, default_headers={"anthropic-beta": "skills-2025-10-02"}
)
skills_response = client_with_skills_beta.beta.skills.list(source="anthropic")
```

**What does the listing return?**
Passing `source="anthropic"` lists the Anthropic-managed skills. They arrive in the response's `data`, and every item has an `id`, a `display_title`, a `latest_version` and a `created_at` value.

**Is the same identifier used in both places?**
Yes. `skills-2025-10-02` appears as an entry in `betas` for message requests and as the `anthropic-beta` header value on the client used for listing.